# Pairing session: reading a 403 halfway through a key swap

Two engineers at a Claude Enterprise organization were replacing the Enterprise Admin API key used by a script that calls the Admin API. The script now sent the new key in this header:

```
Authorization: Bearer <credential>
```

**Ines:** One endpoint answers `403 Forbidden` on the new key. Did I paste the secret wrong?

**Kofi:** Read the message first. A 403 can mean the key lacks a scope, one of the permissions picked when it was made. When that's the reason, the error lists the scopes the endpoint accepts.

**Ines:** It names `read:members`, and I didn't select that. I'll edit the key and add it.

**Kofi:** claude.ai doesn't allow that. A scope can't be added to an existing key, so you have to create another one. List everything the script needs this time and select all of it.

**Ines:** Done. The secret starts with `sk-ant-api01-`. Can I come back for it later?

**Kofi:** Put it in the secrets manager now. This is the only time the full value appears.

**Ines:** Is this process special to Enterprise keys? Our Claude Console organization has a Console Admin API key too.

**Kofi:** The outline is shared. For either kind you create a new key, move the program onto it and check that the calls succeed, and then delete the old key. We're still in the second step, so the original key stays until every call passes.

Ines switched the script to the key with the full scope list and reran it. With all calls succeeding, she deleted the original key on the API settings page in claude.ai.